**Q: Any benchmark numbers for Claude's programmatic tool calling? I assume using fewer tokens costs some quality.**

The reported search results point the other way. On agentic search benchmarks such as BrowseComp and DeepSearchQA, adding programmatic tool calling to basic search tools raised performance by 11 percent on average and consumed 24 percent fewer input tokens. Those benchmarks test multistep web research and complex information retrieval, so read the figures as results for that kind of work, measured against basic search tools alone. Programmatic tool calling is the Claude API feature in which Claude calls tools from code in a code execution container and can filter the data before it reaches the context window.